`--load` is a flag of `mcpdo tools/call` that load-tests a tool. The test runs over the connection that `mcpdo` holds open to the Model Context Protocol (MCP) server. `mcpdo` is the experimental connect-once command-line client in the `@modelcontextprotocol/inspector` package, and `mcpdo help` or `mcpdo <command> --help` prints the full, authoritative list of its flags.